# Code review: a gateway's model list endpoint for Claude Code

**Change under review:** add `/v1/models` to our Anthropic Messages-format gateway so that developers who set `CLAUDE_CODE_ENABLE_GATEWAY_MODEL_DISCOVERY=1` see our models in Claude Code's `/model` picker. The proposed response is:

```json
{
  "models": [
    { "id": "claude-sonnet-4-6", "name": "Claude Sonnet 4.6" },
    { "id": "big-reasoner" }
  ]
}
```

**Comment 1: field names.** Claude Code looks for an array called `data` and takes `id`, `display_name` and `description` from its entries, with the last two optional. Please match this shape:

```json
{
  "data": [
    {
      "id": "claude-sonnet-4-6",
      "display_name": "Claude Sonnet 4.6",
      "description": "Default model for everyday coding tasks"
    },
    { "id": "claude-opus-4-8" }
  ]
}
```

**Comment 2: descriptions.** Each discovered row displays the `description` collapsed onto a single line, so write something short. A row for an entry with no description says "From gateway". Developers on versions before v2.1.257 get that text on every discovered entry regardless of what we send.

**Comment 3: the alias.** `big-reasoner` has neither `claude` nor `anthropic` in it, so the discovery filter discards it. If we keep the alias, developers can still add it manually through Claude Code's model configuration variables.

**Comment 4: latency.** The client calls `GET /v1/models?limit=1000` and gives up after 3 seconds by default, without showing an error. If the handler can't meet that limit, developers can raise it with `CLAUDE_CODE_GATEWAY_MODEL_DISCOVERY_TIMEOUT_MS`, but only on v2.1.269 or later.